A sales engineer in Toronto has three trips coming up: a client visit abroad, a week at the coast with his kids, and a long drive with his brother. He wonders whether one chain's hotel search can handle trips this different, and whether it reaches beyond North America.

The Wyndham Hotels and Resorts plugin for Claude is described for exactly this mix. Its Claude marketplace listing names family vacations, business stays and road trips as the kinds of trips it helps plan, and says users can explore thousands of hotels in more than 95 countries. He can describe each trip in ordinary language within Claude, look through the options, and then continue to Wyndham Hotels & Resorts to book each stay directly.